**Device-based Conditional Access and the Microsoft 365 connectors**

*Our Microsoft Entra tenant uses device-based Conditional Access. Will the Anthropic-hosted Microsoft 365 connector for Claude Desktop on third-party inference work with it?*

No. The hosted option, called the remote connector, doesn't support device-based Conditional Access. Its token exchange happens on the server side, and that exchange has no device identity for the policy to evaluate.

Choose the local connector, which is built into the desktop app. It supports device-based Conditional Access on managed Windows and Mac devices through brokered sign-in. Note both conditions: the devices must be managed, and sign-in must be brokered. The local connector's `microsoftAuthBroker` setting is where you choose how users sign in.